**New here. I picked Cloud gateway in the Claude Code VS Code extension and a browser tab popped up with a code on it. What am I supposed to do with that?**

Compare it with the code displayed in the extension's chat panel in VS Code. Signing in to your organization's Claude apps gateway includes this check, and the two codes must be the same.

When they match, continue on the browser page and sign in with your work account. When they don't match, close the page without signing in and tell your administrator.

The code check comes after you've compared the gateway URL and any certificate fingerprint with what your administrator published. This sign-in requires Claude Code v2.1.316 or later and a gateway URL set on your computer.